**Q:** I keep seeing two sets of state numbers in Zoom RTMS, and "paused" has a different number in each. What's going on?

**A:** RTMS has one enum for the session and another for the stream, and they share names but not all numbers. The RTMS data types reference in the Zoom plugin (anthropics/knowledge-work-plugins) defines both.

`RTMS_SESSION_STATE`: 0 `INACTIVE` (default), 1 `INITIALIZE`, 2 `STARTED`, 3 `PAUSED`, 4 `RESUMED`, 5 `STOPPED`.

`RTMS_STREAM_STATE`: 0 `INACTIVE` (default), 1 `ACTIVE` (streaming), 2 `INTERRUPTED` (connection problem), 3 `TERMINATING` (ending), 4 `TERMINATED` (ended), 5 `PAUSED`, 6 `RESUMED`.

`PAUSED` is therefore 3 for a session and 5 for a stream. A 5 means `STOPPED` for a session, and a 3 means `TERMINATING` for a stream.